**Q: I keep seeing a folder called real_world_prompting in Anthropic's courses repo. What is it?**

That folder holds "Real world prompting," one of the educational courses Anthropic publishes in its GitHub repository anthropics/courses. The course runs across five lessons and teaches how to incorporate key prompting techniques into complex, real world prompts. Its focus is on putting techniques to work inside full prompts, and three of its lessons are walkthroughs of a specific prompt: a medical prompt, a call summarizing prompt and a customer support bot prompt. Anthropic lists it third in the repository's suggested order of courses, after "Anthropic API fundamentals" and the "Prompt engineering interactive tutorial," and before "Prompt evaluations" and "Tool use." A Google Vertex version of the course is also available.